**A Zoom MCP call that succeeds but still reports an error**

Success at the MCP protocol layer does not rule out a failure further down: the result payload of some Zoom tool calls can contain a validation error from the downstream Zoom API. An invalid value such as a bogus `parent_id` is one trigger, and it produces this shape:

```
Upstream API returned error status code: 400 ... "message":"invalid param"
```

The Zoom plugin's MCP error reference attaches this response to `create_file_with_content` and says to fix the argument value, then retry.